**Stop pasting house rules into every request**

Owen keeps a note with his repository's habits (where new files go, which labels pull requests carry, what to install) and pastes it into each Slack message to Claude. Sometimes teammates forget to.

Claude Tag, which works with GitHub repositories from Slack, has a home for these conventions: a `CLAUDE.md` file at the repository root. Owen adds the file layout, pull request labels, and dependencies to install there. The file loads on the turn after Claude clones the repository into a session, so nobody has to repeat it.

A `CLAUDE.md` is guidance rather than a gate. If a pull request must carry a label or must pass a check, Owen should make that a repository rule instead of relying on the file.